A tooling engineer named Sofia is investigating why Claude Code answered a colleague oddly. She can read the colleague's question in the logs, but she needs to see what else went out with each request.

Detailed beta tracing combined with `OTEL_LOG_USER_PROMPTS=1` provides that view in Claude Code's OpenTelemetry export. Under those two conditions, trace spans carry the new user messages, tool results and system reminders sent with each request. They also carry system prompt text and model output. For the system prompt in full, Sofia looks at the `claude_code.system_prompt` event, which holds the complete text.

The variable's name mentions only user prompts, so its reach is easy to underestimate. Once detailed beta tracing is active, it admits tool results and model output to spans as well.